Anthropic's on-demand webinar "Best Practices: Claude for Excel and Claude for PowerPoint" includes a topic on file setup, listed as "How to set your files up for success." Viewers learn to prepare their files so that Claude understands their templates, slide masters and data structures from the start. The intended result is output that fits into the user's existing workflow and does not require heavy cleanup afterward.